**Q: One of my connectors opens the tool's whole site inside Claude, but another one doesn't. Is something broken?**

Probably not. Only some interactive connectors (connectors that show live interfaces in Claude) can open a tool's site in Claude. When one does, you can make changes there yourself or ask Claude to make them for you.

The developer of each connector decides which views and actions to support, so two connectors can look and behave quite differently. A missing site view on one of them may simply mean that its developer hasn't offered that view. Full-site views are also still rolling out on the web and in Claude Desktop to accounts with the new Claude experience, and Claude Mobile doesn't have them yet.